Ingrid, a systems administrator at a university, has just pushed a shorter Claude Code model menu to staff on Google Cloud's Agent Platform. She wants to know it worked before announcing it.

Her managed settings include the `modelPicker` key, which controls the rows in the `/model` picker:

```json
{
  "modelPicker": {
    "replaceBuiltInOptions": true,
    "options": [
      { "model": "opus" },
      { "model": "sonnet" }
    ]
  }
}
```

To confirm the change, she starts a new session and runs `/model`. The picker should show the **Default** row, rows from her `options` list such as **opus**, and any other model the session is using. An extra row for the session's current model is therefore expected, as is **Default**, even though she listed neither. A model missing from the picker is hidden, not blocked, since users can still select it by ID with `--model`.